**Q: Can I model `reason_code` from Managed Agents permission judgements as a strict enum and show it to my users?**

A strict enum is unsafe. In the beta Claude Managed Agents API, `reason_code` appears on `ask` and `deny` judgements made under the `auto` permission policy, where the server judges each tool invocation individually. It is a string of at most 64 characters drawn from an open registry, and clients must tolerate values outside the current set. That set is "indeterminate" for `ask`, and "high_risk" or "indeterminate" for `deny`. Keep a fallback branch for codes you don't recognize.

On `ask` judgements, the code is intended for client branching and audit rather than end-user display. Use it in your logic and logs, and write your own wording for the approval prompt.